A car dealership group's developer needs a realistic test fixture for upload reviews, and nobody has uploaded anything yet. Inference hooks, offered only to Claude Enterprise organizations, asks a server to allow or deny an upload through a file frame. File checks are in beta and need **Check files** on. With **Send file content** off, the body looks like this:

```json
{
  "type": "file",
  "request_id": "req_def456",
  "tenant_id": "11111111-1111-1111-1111-111111111111",
  "session_id": "22222222-2222-2222-2222-222222222222",
  "actor": {
    "type": "user",
    "id": "user_01AbCdEfGhIjKlMnOpQrStUv",
    "email_address": "alice@example.com",
    "groups": [{ "name": "Finance" }]
  },
  "source": {
    "application": "claude-ai",
    "client": "web"
  },
  "metadata": {},
  "file": {
    "file_name": "q2-report.docx",
    "media_type": "application/vnd.openxmlformats-officedocument.wordprocessingml.document",
    "size_bytes": 48213,
    "sensitivity_labels": {
      "type": "found",
      "labels": [
        {
          "type": "mip",
          "label_id": "33333333-3333-3333-3333-333333333333",
          "entra_tenant_id": "44444444-4444-4444-4444-444444444444"
        }
      ]
    },
    "content": {
      "type": "not_sent",
      "reason": "not_enabled"
    }
  }
}
```

The `content` object is still there, but it holds `not_sent` with the reason `not_enabled` in place of the document. The body has no `messages` or `model`, and the fixture shouldn't add them.